# Limiting what an agent can do in the Managed Agents quickstarts

Claude Managed Agents run with sandboxed tools in server-side sessions. Four quickstarts in Anthropic's claude-quickstarts repository add limits of their own, each at a different layer.

The `assistant-ui/` spreadsheet analyst puts a person in the loop. Its bash tool is set to `always_ask`, so each command parks the session and renders an inline Allow/Deny gate that survives a reload. Tool activity appears in cards: a terminal for `bash`, source cards for `web_search`, a diff for `edit`, and a chart for the client-executed `show_chart`.

In `sentry-autofix/`, the host keeps certain decisions. A signed Sentry webhook starts one session per issue. The agent reads the stack trace and Seer's root cause analysis through the Sentry MCP server (with an `mcp_oauth` vault credential), writes a failing test that reproduces the bug in the mounted repository, and pushes a branch. The host then opens the pull request through a custom tool, so the repository, the base branch and a link such as `Fixes SHOP-1A` are never the agent's to choose. The session loses push access once the pull request is open.

The `openshell/` variant of `self-hosted-sandboxes/` confines the sandbox itself. A `policy.yaml` restricts each NVIDIA OpenShell sandbox to a filesystem allowlist and six routes on `api.anthropic.com`. The environment key stays on the host because the per-session token is piped to `ant beta:worker run` over stdin.

Finally, `mcp-server-typescript/` limits callers. It exposes the Sessions API as nine MCP tools and creates no agents of its own. Its HTTP entrypoint binds loopback by default, and `ALLOWED_AGENT_IDS` limits which agents a bearer-token holder can reach.